Adapting a compaction request into a request for some other Claude beta on Amazon Bedrock's InvokeModel API involves two edits. The beta's name has to change, and so does the parameter that goes with it, because a beta is sent as its name plus its own parameter. In Anthropic Python SDK code for compaction on demand, the beta that summarizes a conversation, the two arguments of `client.beta.messages.create` to swap out are `betas=["compact-2026-09-04"]` and `compaction={"type": "summarize"}`.